**Running one task and finishing**

Some code has exactly one job for Claude and no conversation to maintain, such as a serverless function. With the Claude Agent SDK, that code passes a single string as the prompt to `query()`, and the call is over as soon as Claude's answer is complete. The name for this pattern is a single-shot call. Applications that converse with Claude, like chat interfaces, use streaming input instead.